**Q: Claude Code runs our internal CLI fine on my machine. In a cloud session the tool isn't there. What happened?**

A Claude Code cloud session doesn't run on your computer. It starts on a new virtual machine with a copy of your code, so a command line tool (CLI) that you set up on your own machine can be missing there, or present but signed out. Check this before you choose a CLI as the way Claude reaches your system. The CLI route is the fit for people who use Claude Code on their own computers.